An engineer at a regional sales training company, Adaeze, has confirmed that a user's Zoom credential is still valid. She is unsure what else to check before fetching the meeting the user asked for.

The authorization validation flow in the Zoom plugin for Claude's Authorization Patterns reference continues with three more steps after the token check. Step 2 validates required scopes, the named permissions on the token: if the token lacks the scopes for the operation, the app returns a 403 response that lists the required scopes. Step 3 checks resource permissions, asking whether the user has access to this resource and whether the user is an admin, owner or member. Step 4 executes the operation by calling the Zoom API and handling API-level authorization errors.

Step 4 means Adaeze still needs error handling around the Zoom call itself, even after her own backend's checks have passed.